**My gateway logs show Claude Tag sending the same `jti` over and over. I always block duplicate token IDs as replays. Should I here?**

Don't block them. Claude Tag authenticates to your gateway with a JSON Web Token (JWT) in the `Authorization: Bearer` header of every request, and it reuses a token on purpose. One token serves a session's requests for about five minutes, or until your gateway answers 401 to it. A repeated `jti` is therefore normal and must not be treated as a replay.

Avoid the opposite assumption as well, that a session has only one token at a time. A busy session can use many tokens simultaneously.